A developer who multiplies the number of searches by the search fee will underestimate the bill for a Claude API research assistant. The missing part is tokens. Pages retrieved by a first search are counted as input while Claude runs a second and third search in that turn, and they count as input once more when the user asks a follow-up question in a later turn. This is how the web search tool is charged: a fee per search, with standard token costs for search-generated content added to it.